**Side effects of deploying `remoteFileDownloads` by profile or policy**

`remoteFileDownloads` limits the files that users of Claude Desktop 5.1231.0 or later can download from SSH hosts and WSL Code sessions, but delivering it through device management affects more than downloads. Any Claude Desktop profile or policy on the device also changes how WSL sessions work and how shell commands in Code sessions work. This holds even when `remoteFileDownloads` is the only key in the profile or policy.